**Q: Most NDAs we sign are mutual. How does the commercial-legal plugin's NDA triage decide whether we count as the seller or the buyer?**

The nda-review skill in Anthropic's claude-for-legal repository has Claude work out the company's side before applying the playbook, the team's recorded contract positions. If the counterparty is a vendor or partner evaluating your product, you are sales-side. If you are evaluating theirs, you are purchasing-side. The skill notes that the side is usually obvious from context.

A mutual non-disclosure agreement (NDA) still has a side. For those, the skill points to two questions: whose paper it is, and which direction the evaluation is running. When the answer isn't obvious, Claude is told to ask.